**What are the exact steps to move Claude Code onto Console billing once my claude.ai login has expired?**

Set one of two environment variables in the terminal or CI job where Claude Code runs, and then restart Claude Code in that same place:

```bash
# Option 1: a key from the Claude Console
export ANTHROPIC_API_KEY="your-console-key"

# Option 2: a signed-in Anthropic profile
export ANTHROPIC_PROFILE=default
```

A profile is a named credential configuration file, and `default` is one example name. If `/login` previously saved an API key, Claude Code uses that key rather than the profile in `ANTHROPIC_PROFILE`. Team and Enterprise users should ask their administrator first. Any conversation you continue has its earlier messages sent to the Console organization.